During its memory bootstrap, the `start` skill of Anthropic's productivity plugin has Claude examine every task item for four kinds of potential shorthand: names that might be nicknames, acronyms or abbreviations, project references or codenames, and internal terms or jargon. Claude then decodes what it finds interactively with the user, working through the tasks one after another and asking only about terms it hasn't already decoded.